**Reject, do not ignore, a missing schema reference in MCP**

When a Model Context Protocol (MCP) implementation cannot validate with a tool schema because part of it lives at an external address that was never resolved, the recommended response is to reject the schema. Quietly skipping the missing part and treating the schema as permissive is the behavior to avoid. This handling of an unresolved external `$ref`, the JSON Schema reference keyword, is a SHOULD-level rule in the security guidance of SEP-2106, the proposal created on 2026-01-06 that has reached Final status.